The iOS Join/Start Pattern in the Zoom plugin for Claude, kept in the anthropics/knowledge-work-plugins repository, closes its guardrails with an instruction about saved state: "Persist minimal state needed for background recovery." An iOS app using Zoom's Meeting SDK should therefore store some state, limited to what background recovery requires. The instruction covers both the attendee join flow and the host start flow.